In "Using LLMs to secure source code," a guide on finding and fixing vulnerabilities with Claude Opus, Anthropic warns about a narrow kind of fix. Models may address a finding only at one specific call site, the place in the code where the problem was flagged, and leave the root cause untouched. The remedy the guide offers is small: simply prompting the model to identify the root cause and fix it can be effective.